**Doesn't Claude forget everything between conversations? A friend says hers remembers her job, and she isn't even paying.**

Your friend is right. Claude has a memory feature that lets it remember context from your chats and carry it into new conversations and into tasks you hand to Claude Cowork. Memory is on by default for the Free, Pro, Max, and Ultra plans, so a subscription isn't required. It works on the web, Claude Desktop, and Claude Mobile, where you should update to the latest version of the app.

Two conditions matter. On Team and Enterprise plans, owners control whether memory is available. And Cowork shares memory only when it runs in the cloud, since Cowork sessions that run locally on your computer don't use it.